Priya maintains a small web shop and lets Claude Code work through a refactor without asking her about every command. Halfway through, Claude stops, and a prompt says `Blocked by auto mode` for a cleanup command that she asked for herself. Her first instinct is to copy the command into a second terminal.

She doesn't need to. Auto mode is the Claude Code mode that skips routine permission prompts and sends tool calls through a classifier, which blocks what it judges irreversible, destructive, or aimed outside the environment. When it blocks something she intended, she can allow the action from that prompt, and Claude can retry it.

If the blocked action is a shell command and she chooses **Always allow**, Claude Code can also add a permission rule for that exact command.